**Q: Someone told me that more than half of the Fortune 500 uses Warp. That sounded high. Is it accurate?**

A: Yes, going by the figures in Anthropic's August 26, 2026 article about Warp, the AI-powered terminal and agentic development environment. At that point 56% of the Fortune 500 used Warp. The same article reported that the company had raised $73M and that 800K monthly developers built on Warp. On usage, 10M Claude Code sessions had run inside Warp to date, at a rate of 400K+ per week. Warp's own agent had a separate count: 40M total Warp Agent conversations. All of these numbers describe Warp as of that publication date.